Leaving geography unspecified on the Claude API means global routing at standard prices. Restricting inference to the United States raises the price to 1.1x standard, and how it is selected depends on where Claude is called. On the Claude API, with a Claude 4.6 or later model, the request carries `inference_geo: "us"`. In Claude in Microsoft Foundry, a deployment hosted on Azure gets the same restriction and the same multiplier by using the deployment type named US Data Zone Standard.